**Q: If our history-editing logic passes every test on the model we use today, doesn't that prove it's compatible with Claude Sonnet 5.6?**

Passing on an older model proves little here. Claude Sonnet 5.6 is subject to a prefix check: when a thinking block is sent back, the API confirms that the system prompt, tools and earlier messages ahead of it are unchanged, and by default a mismatch returns a "bound to a different conversation" 400 error.

Claude Sonnet 5, Sonnet 4.6, Sonnet 4.5, Sonnet 4 and Haiku 4.5 don't run that check at all. Claude Sonnet 5.5 and Claude Haiku 5.5 might accept a request that Claude Sonnet 5.6 rejects. Run the tests against `claude-sonnet-5-6` itself, and do it outside a batch, since a failing batch item returns no error by default.